**I keep hearing about "agent loops" with Claude Code. What are they, and what are they made from?**

Agent loops are repeating workflows that keep running until a stop condition is met. According to Anthropic's June 18, 2026 article "Steering Claude Code," skills and hooks are the building blocks for designing them. Skills are folders of instructions, scripts and resources that Claude loads dynamically, and hooks are user-defined commands, HTTP endpoints or LLM prompts that fire on lifecycle events such as file edits or tool calls.